Network access in an Agent Skill shows up as URLs, API endpoints, or `fetch`, `curl` and `requests` calls. Enterprise vetting gives it High concern as a potential data exfiltration vector. Reviewers should search the Skill's instructions as well as its scripts for these strings:

```
http
requests.get
urllib
curl
fetch
```

Any external URL the Skill references should be confirmed to point to an expected domain.